Zack Field, Engineer at the financial operations company Ramp, described how widely Claude Code was used there: "We're seeing usage across product, design, data teams, and definitely engineering." In Anthropic's customer story he singled out the data use cases as particularly interesting, because they let team members interact with Ramp's Snowflake data warehouse using natural language instead of writing complex queries.